**Getting a reusable Claude Code prompt without writing the file**

A single request is enough to produce a saved, reusable prompt in Claude Code. The example in Anthropic's November 25, 2025 guide to CLAUDE.md files reads: "Create a custom slash command called /performance-optimization that analyzes code for database query issues, algorithm efficiency, memory management, and caching opportunities." Anthropic says Claude responds by writing `.claude/commands/performance-optimization.md`, with no manual authoring needed, and that the result can be used right away. What the user ends up with is the custom slash command `/performance-optimization`.